**What do I get if I run the MCP Inspector with no flags?**

*Do I need to give it a mode, and do I have to name my server up front?*

Neither is required. With no mode flag, the MCP Inspector (the tool for testing Model Context Protocol servers) starts its Web client, a full graphical inspector in the browser. It is the default and the richest of the three clients. You can hand it the command for a local stdio server, or start it empty and add servers in the UI:

```bash
# Connect to a local stdio server
npx @modelcontextprotocol/inspector node path/to/server/index.js

# No target; add servers from the UI
npx @modelcontextprotocol/inspector
```